When two Claude organizations have connected the same Microsoft Entra tenant, a Microsoft Purview label picked by either one is blocked in Claude for Excel, PowerPoint, Word, and Outlook. A member can therefore meet a block on a label that only the other organization selected. In the ordinary case, an organization's choices apply to members signed in to the add-ins with an account in that organization. Both rules belong to sensitivity label blocking, an Enterprise plan feature.